**The SDK span's place in a trace (Anthropic Java SDK)**

The SDK span is the OpenTelemetry span for a call made through the Anthropic Java SDK, and it contains the API span, the span for the Claude API's part of the trace. When the SDK is called from inside a span that the application created, that application span contains the SDK span. The result is three nested levels, application, SDK and API, which connects API spans to the application's own traces.